**Trying `claude-opus-5` first, then `claude-opus-4-8`**

Say an app calls `claude-opus-5-5` on the Claude Messages API and wants a refused request to go to `claude-opus-5`, and then to `claude-opus-4-8` if that one declines as well. The order is expressed as a list on the request, shown here in Python:

```python
fallbacks=[{"model": "claude-opus-5"}, {"model": "claude-opus-4-8"}]
```

The limit is three models, each drawn from the permitted fallback models of the requested model. This list form of `fallbacks` belongs to server-side fallback, which is in beta and needs `server-side-fallback-2026-07-01`.